"Claim code is invalid, expired, or already used" is the error the Claude console shows when it won't accept a Claude Tag pairing code, the code that links a Slack workspace to a Claude organization. Each code is single-use and lasts 15 minutes. To recover, send `@Claude connect` in Slack again and paste the new code into the console right away.